**Q: What should I review before quiz 6 in the Claude on Google Cloud course, and how long does it take?**

Quiz 6 of 9 is the "Quiz on features of Claude", a 5-minute quiz that closes the "Features of Claude" module of the Claude Academy course "Claude on Google Cloud". Review that module's lessons: extended thinking, image support, citations and prompt caching. Prompt caching gets three lessons, titled "Prompt caching", "Rules of prompt caching" and "Prompt caching in action". Answer the questions for Claude Haiku 4.5, the model the course uses. The lesson that follows the quiz is "Introducing MCP".